Vercel MCP is Vercel's official MCP server. In the Claude marketplace it appears under the name Vercel, as a connector with an "Add to Claude" option. The listing sums up its purpose in one line: "Analyze, debug, and manage projects and deployments." Once the connector is added, those three kinds of work on Vercel projects and deployments are what it is meant to support from within Claude.